Knitting patterns for a yarn shop's app are written by agents on self-hosted Claude Managed Agents. The shop upgraded from a 0.16.x release, disliked the result, and plans to redeploy that old release. Its developer filters the list of files to save by session creation date and skips anything older than the upgrade.

That filter misses files. When redeploying release 0.16.x or earlier, every session that ran after the upgrade can lose its `/workspace` files, no matter when it was created. A pattern session opened weeks before the upgrade and continued afterward is exposed too. Creation date is the right test for a database restore, where the sessions at risk are those created since the backup.

For the redeploy, the developer should list all sessions that ran after the upgrade and save the wanted files to a separate `.tar` file for each one.